A product manager at a small startup notices that some companies offer a new AI model to their users on the very day it is released, and he wonders how they could have checked it so quickly. According to Anthropic's February 9, 2026 article on early testing of Claude Opus 4.6, a small group of customers gets access days before a new Claude model goes live. These customers work with pre-production research models and run them against real workloads. They are trying to learn three things: what the model is great at, where it breaks, and whether it is ready to ship to their own users the moment Anthropic launches it publicly. Anthropic describes the review window as tight, with teams clearing their calendars and setting up war rooms.